A player who wants to find the point where a completed chess game turned can paste that game into Claude and get each move examined by the Stockfish chess engine. The check covers every move of the game, and Claude is the one that has Stockfish run it. The plugin that offers this review is called Chess Analysis, and it appears in the Claude marketplace.